An advisor thread in Claude Managed Agents (beta) shows up in the session's thread list. It is the thread in which an advisor model answers a mid-turn consultation from the primary thread. Its `agent` field has type `advisor` and names the model that was configured, and its `parent_thread_id` is set to the primary thread. With `claude-opus-5-6` configured as the advisor, the `agent` value is:

```json
{"type": "advisor", "model": "claude-opus-5-6"}
```